**Text editor tool: the code that the developer supplies**

The Claude API text editor tool (`str_replace_based_edit_tool`) is a client-side tool. Claude sends commands, and the developer's code touches the files. That code has two parts. The first is a set of helper functions for file operations such as reading, writing and modifying files, to which backup functionality can be added for recovering from mistakes. The second is a function that receives each tool call from Claude and processes it according to its command type: `view`, `str_replace`, `create` or `insert`.